The Claude Science app is an AI workbench for scientists from Anthropic. According to Anthropic, it integrates the tools that researchers commonly use, produces auditable artifacts, and provides flexible access to computing resources. The app runs analyses and searches databases, and it traces every step of the work from data wrangling to publication.